For safety, the developer of a genealogy research helper built on Claude lets the tuning loop work on a temporary copy of `prompts/system.md` kept under `.claude/hillclimb/`. She wants the winning edits to go into her repo later without retyping them.

Eval hill-climbing (rounds of changing the app and re-scoring it on a fixed eval) handles this through how each round's diff is cut. `vN/change.patch` is cut against the real source paths, never against a scratch copy under `.claude/hillclimb/`. When the loop iterates on a temporary copy, the original file is the one to diff, so the patch names `prompts/system.md`. Each hunk then reads as an edit she can apply directly to the repo. The same patch is what the full report viewer renders in its diff drawer, which opens when she clicks a variant row in Summary.